**Are all ScheduleWakeup fields really optional?**

*Every property on `ScheduleWakeupInput` in the TypeScript Agent SDK has a question mark, so I assumed an input with only a `prompt` is complete. Am I reading that right?*

Not quite. TypeScript marks all five fields optional, but three of them are conditionally required:

```typescript
type ScheduleWakeupInput = {
  delaySeconds?: number; // required unless stop is true
  reason?: string; // required unless stop is true
  prompt?: string; // required unless stop is true
  noop?: boolean;
  stop?: boolean;
};
```

`ScheduleWakeup` is the Claude Code tool that fires a prompt once after a delay. An input that schedules a wake-up must carry `delaySeconds` (a number), `reason` (a string) and `prompt` (a string) together. You can leave those three out only when `stop` is `true`. The remaining two fields, `noop` and `stop`, are booleans.